**A coworker says pressing `d` in Claude Code's `/model` picker sets my default model and that `/model` only affects the current session. Is that right?**

That described Claude Code 2.1.144 (May 19, 2026). In that release, `/model` changed the model for the current session only, and pressing `d` in the model picker set a default for new sessions.

Version 2.1.153 (May 28, 2026) turned it around. `/model` began saving your selection as the default for new sessions, matching the IDE, and the `d` action was replaced by `s`, which switches models for the current session only. Anyone who had customized the `modelPicker:setAsDefault` keybinding was told to rename it to `modelPicker:thisSessionOnly` in keybindings.json. Run `claude --version` to see whether your install predates that reversal.